Strict tool input on the Claude API may not follow the fragment-by-fragment pattern that fine-grained tool streaming normally produces. Fine-grained streaming sends a tool's input as Claude generates it, but for a strict tool the input can come in larger parts, or entirely at the end of the call, even though `eager_input_streaming` is on. There is a second caveat: the call's block can stay open while its input is cut short.